The chief operating officer of a healthcare supplier has never presented to a potential acquirer. She asks the company's bankers what order the topics usually run in and what rules the visitors will be given beforehand.

Both answers appear in the management meeting invitation described by the process-letter skill, part of the Investment Banking plugin in Anthropic's anthropics/financial-services repository. A management meeting is the session in a sell-side M&A process where people from the company present to a buyer. The skill gives the typical management presentation agenda as overview, financials, operations, growth and Q&A. In that order, operations follows financials, and Q&A comes last. The ground rules it lists are no recording, confidentiality and a format for questions. The same invitation explains how the buyer can submit additional questions after the meeting.